An engineering manager has been offered a new AI tool and is unsure how to judge it before letting it influence real choices. He also has to tell his team which calls stay with people during their busiest season.

The Shopify webinar "Engineers, agents, and Black Friday: what Shopify learned at peak," listed on claude.com for December 3, 2026, names both questions among the things attendees will learn. One topic is "How to test an AI tool against your team's past decisions before you trust it with new ones," which puts the check against earlier decisions ahead of any trust with new ones. Another is "Where agents earned their place in peak preparation, and where a person still has to make the call." The speaker, Shopify's VP and Head of Engineering Farhan Thawar, gives his own views, which don't represent Anthropic.